After a planning cleanup, a scrum master wants to remove a batch of duplicate tickets and asks Claude to delete them from Jira, only to find that deleting is not available to him.

The reason lies in how the Atlassian connector for Claude is configured. The connector is Atlassian's Rovo MCP Server, and the organization admin's Rovo MCP server settings control which read, write and delete operations are available. Jira delete tools and Jira project-administration tools are off unless the organization admin enables them. The scrum master's next step is to ask his organization admin whether those tools should be turned on in the Rovo MCP server settings. Even once they are enabled, each action still runs with his existing Atlassian permissions, and each tool call is recorded in the organization's audit log.